**Q: If I turn off Claude Code for our Claude for Government members, the people already signed in keep access until the app refreshes its settings, right?**

Not since release 2026.09.10.1. That Claude for Government release changed the "Claude Code" and "Claude for Microsoft 365" switches under Config > Product availability. Turning a product off began taking effect at once for members already signed in to it, instead of waiting for the product to re-read its settings. Expect no delay for either product, and time the change accordingly if people are in the middle of work. The release also changed what members see: someone who signs in to Claude for Microsoft 365 while it is off is told so on the sign-in page.